**Which model IDs work with Linked billing?**

Linked billing, the beta Claude Platform OAuth feature that lets a customer's Claude organization pay for usage in your product, supports twenty models on the Claude API:

- Fable: `claude-fable-5-2`, `claude-fable-5-1`, `claude-fable-5`
- Mythos: `claude-mythos-5-2`, `claude-mythos-5-1`, `claude-mythos-5`, `claude-mythos-preview`
- Opus: `claude-opus-5-6`, `claude-opus-5-5`, `claude-opus-5`, `claude-opus-4-8`, `claude-opus-4-7`, `claude-opus-4-6`, `claude-opus-4-5-20251101`
- Sonnet: `claude-sonnet-5-6`, `claude-sonnet-5-5`, `claude-sonnet-5`, `claude-sonnet-4-6`
- Haiku: `claude-haiku-5-5`, `claude-haiku-4-5-20251001`

Two of the IDs end in a date: `claude-opus-4-5-20251101` and `claude-haiku-4-5-20251001`. Check the model that your product calls against this list before you offer customers the option to pay.